Suppose Anthropic is unable to use the key attached to an organization's Default Workspace. During that period, any endpoint depending on the key loses its events. The endpoints in question belong to organization webhooks (beta) on Claude Platform, and this event loss is the change that CMEK, or customer-managed encryption keys, brings to them. The feature itself remains usable on the Claude API.